The reply `/plugin isn't available in this environment.` is what Claude Code gives when the `/plugin` command is tried in a non-interactive run. It doesn't mean plugins are unusable there, since anything already installed loads as part of the run. Installation and management move to your shell, where the `claude plugin` family of commands handles them. The non-interactive mode with this behavior is the one started with `claude -p`.